A podcast app shows a short episode summary on a small card, where an introductory sentence wastes space. The developer used to supply `Here is the requested summary:\n` as the start of Claude's reply so that only the summary followed.

This technique, a prefill on the last assistant turn, returns a 400 error on Claude 4.6 and later models and on Claude Mythos Preview. The replacement is a direct instruction in the system prompt:

```text
Respond directly without preamble. Do not start with phrases like 'Here is...', 'Based on...', etc.
```

Three alternatives exist on the Claude API. The developer can direct Claude to put its output inside XML tags, use structured outputs (which make a response follow a given schema), or use tool calling. Should an occasional preamble still slip through, the app can strip it in post-processing before filling the card.